Whenever a GitHub token is replaced, the Go worker behind a greenhouse-sensor platform throws away its agent's session and starts a new one with the fresh token. Claude Managed Agents lets the existing session stay: the token on a mounted repository can be rotated in place with two calls under `client.Beta.Sessions.Resources`.

A mounted repository is a session resource with an ID of its own, so the first call, `List`, finds that ID. The second call, `Update`, takes the resource ID as its argument and receives the session ID and the new token in its params.

```go
listed, err := client.Beta.Sessions.Resources.List(ctx, session.ID, anthropic.BetaSessionResourceListParams{})
if err != nil {
    panic(err)
}
repoResourceID := listed.Data[0].ID

_, err = client.Beta.Sessions.Resources.Update(ctx, repoResourceID, anthropic.BetaSessionResourceUpdateParams{
    SessionID:          session.ID,
    AuthorizationToken: "ghp_your_new_github_token",
})
```

Here `listed.Data[0]` is simply the first resource returned, and the new token is a plain string.